HHH is shorthand for three words: helpful, honest and harmless. Together they form a research framework, and that framework informs the way Claude is trained to be beneficial to society. It should be kept separate from "AI assistant for life and work," which is the Claude product tagline. One is a framework from research that bears on training, and the other is a product tagline.